Paged because payments are failing, a backend developer on her first on-call week has no idea whether to look at her own code or at a vendor. The fictional card-declines triage reference in Anthropic's `anthropics/oncall-kit` repository, a sample guide for a made-up web shop, makes scope the first of its ordered checks. Using `metrics`, the responder breaks the decline rate down by processor, by card network and by region, and asks whether the rise is in one slice or in all of them. Its rule of thumb is approximate: "one processor ≈ upstream; all ≈ us." A spike confined to one processor points roughly to a problem at that processor, while a spike across every slice points to the shop's own systems. She would run this breakdown before the later checks on upstream status, timeline and decline reasons.